**Our Claude Managed Agents webhook code has always fetched sessions with `data.id`, and it works. I thought that was the standard field. Any reason to touch it?**

Yes, `data.id` is deprecated, so your code shouldn't rely on it. The lookup works because a session webhook such as `session.status_idled` repeats the session ID there. The supported approach is to fetch each resource by the ID field named after it: `data.session_id` for sessions, or `data.vault_credential_id` for a `vault_credential.refresh_failed` event. In the Python SDK the change is one line:

```python
session = client.beta.sessions.retrieve(event.data.session_id)
```

The deprecation applies to the nested field only. The top-level `id`, which identifies the event, remains the value to deduplicate on.